The dollar profile is the money half of a Claude API cost audit, read from `GET /v1/organizations/analytics/cost` in the Usage and Cost Analytics API. It repeats `group_by[]` three times and covers the same range as the matching `/usage` read:

```
GET /v1/organizations/analytics/cost?group_by[]=model&group_by[]=cost_type&group_by[]=token_type&starting_at=<UTC midnight>&ending_at=<UTC midnight>
```

The placeholders stand for the usage read's boundaries. Spend is the sum of the `amount` values, which are expressed in cents, so a summed `amount` of 25000 means $250.